Ten minutes after repairing bucket permissions for a museum audio-guide app, an engineer asks Anthropic for the bucket's state, sees it still marked bad, and starts to undo the repair.

That reading misunderstands the response. On Claude Platform, `GET /v1/organizations/external_storage/{external_storage_id}` returns the record for a customer-owned storage bucket, and the response isn't a live test. Two fields explain what it holds. `status.healthy` says whether the bucket passed the latest check that reached a result. `status.last_checked_at` says when that check ran. Anthropic's check runs once a day, so a timestamp older than the repair means the value describes the bucket before the fix.

The engineer should compare `status.last_checked_at` with the time of the change before drawing a conclusion. The Admin API request takes an Admin API key or an `org:admin` token and needs the `anthropic-beta: efs-2026-10-01` header.